`ReadWriteSoftDeleteRetentionPrefixes` is the object grant of the maintenance role in Anthropic's Enterprise Frontier Safeguards (EFS) CloudFormation template for a customer-held S3 bucket. It covers `slab/`, `media/` and `slab-manifest/`, at the top of the bucket and under `safeguards-data/`:

```yaml
Action: ["s3:GetObject", "s3:GetObjectVersion", "s3:PutObject", "s3:DeleteObject", "s3:AbortMultipartUpload", "s3:ListMultipartUploadParts"]
```

`s3:DeleteObjectVersion` is absent, so the role only soft-deletes and never removes a version. Its trust policy accepts `anthropic-efs-maint-manifest`, `anthropic-efs-maint-rewrite`, `anthropic-efs-maint-reclaim` and `anthropic-efs-maint-backstop` as source identities.